**Hosting agent sessions on Amazon EKS**

Dana's team runs everything on EKS and wants a dedicated group of nodes for its agents' work. The fit is the self-hosted sandboxes of Claude Managed Agents, one gVisor pod per session, installed with the Helm chart `cma-sandboxes`. She prepares the cluster in three steps:

1. Install the upstream Agent Sandbox controller, which manages the sandbox pods, with its extensions.
2. Create a node group for sandboxes with gVisor's `runsc` installed and registered as a containerd handler named `runsc`. The group is both labelled and tainted `cma.anthropic.com/sandbox-node=true`.
3. Use a CNI (network plugin) that enforces NetworkPolicy: the VPC CNI with network policy enabled, or Cilium.

Her chart settings file then names the platform:

```yaml
platform: eks
```

With that value, the chart registers the `gvisor` RuntimeClass against the sandbox node group for her.